Under **Safety Case and Transcript storage**, a refused Enterprise Frontier Safeguards (beta) Amazon S3 bucket whose roles don't have fixed names (such as `anthropic-efs-ingest`) is usually yours to repair: fix what the failed checks list and save the workspace again. Three situations go to your Anthropic account team instead:

- The only failed check starts with "Another organization's External Storage".
- The message says the bucket can't store Cases and transcripts.
- The message says storage can't be attached for transcripts yet.